**`aws_iam_role_policy.media_erasure`**

`aws_iam_role_policy.media_erasure` creates the policy `anthropic-media-erasure` in the review-only Amazon S3 Terraform file for Enterprise Frontier Safeguards (EFS). It consists of `ListMediaVersions`, which allows `s3:ListBucketVersions`, and `HardDeleteMediaVersions`, shown below. Both stop at `media/*` and `safeguards-data/media/*`. The policy contains no KMS action, and `s3:GetObject`, `s3:PutObject` and `s3:DeleteObject` are all absent.

```hcl
{
  Sid      = "HardDeleteMediaVersions"
  Effect   = "Allow"
  Action   = "s3:DeleteObjectVersion"
  Resource = ["${local.bucket_arn}/media/*", "${local.bucket_arn}/safeguards-data/media/*"]
},
```